**Missing subagent text in a Python Agent SDK message stream**

What a foreground subagent writes and thinks is absent from the message stream under default settings, because Claude Code leaves out that subagent's text and thinking blocks. An app that wants to display or log them has to ask for forwarding. The request is the `forward_subagent_text` option of `ClaudeAgentOptions`, changed from its default of `False` to `True`. Python Agent SDK 0.2.140 is the earliest version that supports it.

```python
async for message in query(
    prompt="Review this module",
    options=ClaudeAgentOptions(forward_subagent_text=True),
):
    print(message)
```